A first-year graduate student in an oncology lab keeps hearing that AI agents can be put to work in research. He would like to hear it from a fellow student who has tried this on cancer problems, in addition to the people who build the software.

Faith Ogundimu is such a person. She is a PhD candidate in cancer epigenomics research at RCSI and was one of the winners of a hackathon for Claude Science, Anthropic's AI workbench for every stage of scientific research. Anthropic features her as a speaker in its on-demand webinar "Claude Science AMA: How to accelerate scientific discovery." Her part covers how she is deploying agents into cancer research workflows and what she learned along the way. Anthropic bills it as a bonus alongside the product team's live demos and open Q&A.